**Per-step harness instructions and mid-turn messaging on Claude Sonnet 5.5**

Per-step harness instructions are directions or context that an agent harness inserts after the tool results on every step. They can trigger a misread in which Claude Sonnet 5.5 treats legitimate text as possible prompt injection. Letting users send messages partway through a multistep turn can do the same, since in both cases text lands right after tool results. An occasional one-turn reminder shows up far less often than per-step text. If the model still reacts to such a reminder, send it less often.